Middleware that reads a Claude API request and forwards it intact has two needs: readable fields and a lossless body. The same goes for JSON kept in a database or from an earlier request. The Anthropic Go SDK meets each need with one call.

```go
var params anthropic.MessageNewParams
if err := params.UnmarshalJSON(body); err != nil {
	panic(err)
}
fmt.Println(params.Model)    // fields are readable
param.SetJSON(body, &params) // raw JSON attached
params.MaxTokens = 2048      // not sent; the raw JSON is
```

With `MessageNewParams`, the raw JSON replaces the body fields, so edits to them don't reach the API. Parsing is done by `UnmarshalJSON`, and attaching by `param.SetJSON`, which needs SDK v1.20.0 or later.